**Q: After updating Claude Code, my mod's tests that check `next.origin` for an exact match started failing. I didn't touch the code. What changed?**

The origin object gained fields. Claude Code 2.1.333 (November 30, 2026) added `pluginId` to `next.origin` on a mod's own `$` calls, and it added `isOfficial` where that applies. A test that compares the origin exactly needs the new fields, because the expected value written before this release lacks them.

Update the expected origin in those tests to include `pluginId`. Add `isOfficial` in the cases where it applies; it is not present on every origin. The change concerns the origin seen on a mod's own `$` calls.